An embedded engineer is setting up the Bluetooth service table on an nRF52 so that it can exchange messages with the Claude desktop app, and she needs the exact identifiers and the direction of each channel. The Hardware Buddy BLE Protocol, which the Claude desktop apps speak over Bluetooth LE, uses the Nordic UART Service, the de-facto serial-over-BLE standard. It has a service UUID and two characteristics:

| Role | UUID |
| --- | --- |
| Service | `6e400001-b5a3-f393-e0a9-e50e24dcca9e` |
| RX (desktop → device, write) | `6e400002-b5a3-f393-e0a9-e50e24dcca9e` |
| TX (device → desktop, notify) | `6e400003-b5a3-f393-e0a9-e50e24dcca9e` |

The desktop writes to RX, so her firmware reads incoming messages there. Her device sends its own messages as notifications on TX. The three UUIDs differ only in the last digit of the first group.